**Zoom webinar types**

The "Webinar Types" table in the REST API webinars reference of the partner-built Zoom plugin (anthropics/knowledge-work-plugins) lists three numeric values. Value 5 is a single webinar. Value 6 is a recurring webinar with no fixed time, meaning it has no schedule. Value 9 is a recurring webinar with a fixed time, which does have a schedule. The reference's example body for creating a webinar uses the first of these:

```json
"type": 5
```